No-change rebuilds measure build variance before round 1 of an eval hillclimb on a Claude-powered app. They apply when the prompt being tuned stochastically generates the artifact that gets scored, for example a retrieval index. The procedure is to rebuild the baseline artifact two or three times with the prompt unchanged and to score every build in the same way. The spread among those scores is the floor: the effect of one edit has to clear it.